**How to declare components at custom paths in a Claude Code plugin**

Suppose a Claude Code plugin called `deploy-tools` keeps some components away from their default locations and also ships a Node MCP server. Both are declared in the plugin's manifest, `plugin.json`.

1. Create the manifest at `.claude-plugin/plugin.json` under the plugin root. Leave everything else at the root. Directories such as `skills/`, `commands/`, and `hooks/` do not go inside `.claude-plugin/`.

2. Point each component key at its path, and define the MCP server inline under `mcpServers`:

```json
{
  "name": "deploy-tools",
  "skills": ["./extra-skills/"],
  "agents": ["./agents/reviewer.md"],
  "hooks": "./config/extra-hooks.json",
  "lspServers": "./.lsp.json",
  "outputStyles": "./styles/",
  "experimental": {
    "themes": "./themes/",
    "monitors": "./config/monitors.json"
  },
  "mcpServers": {
    "deploy-api": {
      "command": "node",
      "args": ["${CLAUDE_PLUGIN_ROOT}/server.js"]
    }
  }
}
```

The `deploy-api` entry reaches the plugin's own `server.js` through the `${CLAUDE_PLUGIN_ROOT}` variable.

3. Confirm that each component path you named exists in the plugin directory. A manifest that refers to `./styles/` cannot pass validation while that directory is missing.

4. From your shell, run the authoritative manifest check against the plugin directory:

```bash
claude plugin validate ./deploy-tools
```

The result is one of three messages. `Validation passed` tells you that the manifest loads. `Validation passed with warnings` also means that it loads, though something should be fixed. The manifest above leaves out `version`, `description`, and `author`, and a missing one of those produces a warning. `Validation failed` covers problems such as a path that is missing or one that escapes the plugin root.